**Grouping Claude Code spans by conversation**

To tell which conversation a span belongs to, Claude Code's beta tracing supplies the session ID for main-session spans and the subagent's `agent_id` for subagent spans, whatever `OTEL_METRICS_INCLUDE_SESSION_ID` is set to. Coverage is imperfect: the value is missing from most spans of in-process teammates, and some subagent or in-process teammate spans include the session ID. Available from Claude Code v2.1.300, this GenAI semantic convention attribute is named `gen_ai.conversation.id`.